The xlsx skill in the excel-demo of anthropics/claude-agent-sdk-demos lists four common Excel formula errors for Claude to fix after recalculating a workbook with `recalc.py`. `#REF!` signals invalid cell references. `#DIV/0!` signals division by zero. `#VALUE!` means that a formula received the wrong data type, and `#NAME?` means that the formula name is unrecognized. The list belongs to the final step of the skill's workflow, in which errors are verified and fixed.